**Recipe: report active Claude API keys that never expire**

*Problem.* You want a list of the active API keys in your organization that have no expiration date, so that their owners can decide whether each one is still needed.

*Solution.* Use the Claude Admin API through the Python SDK. Its methods live under `client.organization`, and the default client reads an Admin API key from `ANTHROPIC_API_KEY`.

```python
import anthropic

client = anthropic.Anthropic()

organization = client.organization.retrieve()
print(f"Report for {organization.name} ({organization.id})")

for api_key in client.organization.api_keys.list(limit=10, status="active"):
    if api_key.expires_at is None:
        print(f"{api_key.id}: {api_key.name} ({api_key.status})")
```

*Discussion.* The test relies on `expires_at`, which holds the time at which a key expires and is `null` in the response when the key has no expiration.

The list call omits `workspace_id` on purpose. Without that filter, the result includes every Developer API key that your credential is able to list. Adding it, as in `workspace_id="wrkspc_..."`, would hide keys that are scoped to the whole organization, because they appear under no workspace filter. The default workspace is no exception: its ID selects only keys scoped to the default workspace.

*Follow-up.* When an owner confirms that a key is unused, deactivate it. The same method also renames keys, and it returns the key's `id`, `name` and `status`:

```python
api_key = client.organization.api_keys.update(
    "apikey_01Rj2N8SVvo6BePZj99NhmiT", status="inactive", name="New Key Name"
)
print(api_key.id, api_key.name, api_key.status)
```